**Writing instructions for computer use**

Computer use lets Claude perform tasks on a desktop, and three guidelines apply to how you instruct it:

- Be specific about what you want Claude to test or accomplish.
- Provide clear success criteria for each task.
- Break complex workflows into smaller, manageable steps.

A test case such as "Verify that typing 'Did you read @' displays autocomplete options" names both the action to take and the outcome that counts as success.